**Troubleshooting entry: getting started with Claude CMEK on AWS KMS**

These entries concern customer-managed encryption keys (CMEK), where an AWS KMS key in your account protects data in Claude Platform or Claude Enterprise.

**CloudTrail shows access-denied errors after I checked the key.** Four access-denied errors appear in AWS CloudTrail every time Claude checks the key. They are expected, and you can filter them out.

**I am unsure which organization ID belongs in the key policy.** Use the Anthropic organization ID as a UUID, dropping the `org_` prefix. Copy it from the Organization page of the Claude Console (platform.claude.com/settings/organization), or in claude.ai from **Organization settings**, on the **Organization and access** page. If someone else creates the key, give them this ID.

**I need to know which AWS permissions to request.** Creating the key and setting its policy takes `kms:CreateKey` and `kms:PutKeyPolicy`.

**Our AWS account limits KMS access by IP address.** Update the restriction so that Anthropic's outbound IP addresses are allowed.

**I want to confirm that my Claude organization is ready.** Check that CMEK is turned on for the organization, that the Compliance API is on, and that Anthropic has approved the organization for Access Transparency. Then check your role. Claude Platform requires an Organization Admin, while Claude Enterprise requires an Owner or a Primary Owner.